"New skill, or new version of an old one?" is the question that decides which `POST` to send to the Skills API on Claude Platform. When nothing exists yet, the request goes to the top-level collection. When the skill is already there and a fresh edition needs publishing, the request goes to the versions collection beneath that skill's ID.

```http
# The skill does not exist yet (Create Skill)
POST /v1/skills

# The skill exists and needs a new version (Create Version)
POST /v1/skills/{id}/versions
```

Both calls share a method, so the path alone separates them.